College students who need individual help at any hour, and professors stretched too thin to supply it, are the two groups served by AI-powered digital twins of professors. These virtual teaching assistants offer personalized, round-the-clock support and ease the burden on faculty. The company that creates them is Praxis AI, a small North American education business whose CEO is David James Clarke IV, and it builds them with Claude accessed through Amazon Bedrock.